A Claude Enterprise organization that wants to pull figures on who is active, which projects, skills, and connectors get used, and what the usage costs gets them from the Claude Enterprise Analytics API. Its endpoints return engagement, adoption, and cost data for the whole organization. A Console Admin API key cannot call them; access requires an Analytics API key from claude.ai. For viewing engagement and adoption inside the product instead of through code, claude.ai has an Analytics dashboard.